**Q: I figured the student worksheet was optional for social studies, so a lesson could come back as just a plan and an observation sheet. True?**

No. Anthropic's `k12-lesson-plan-creation` skill tells Claude to always include a `student_materials` document alongside `lesson_plan` and `observation_template` for social studies, because these inquiry lessons always have written analysis questions. A fourth document is conditional: when sources are registered, the skill also calls for a `source_packet`. That packet contains one `from_shared` block per source and a one-line note, "Read these with the worksheet". The student worksheet opens with the line "See your Source Packet for Source A and Source B."